**Arguments of `Anthropic::FilePart.new`**

The constructor `Anthropic::FilePart.new` builds the value passed as `file:` to `client.files.upload`, the Claude Files API upload method in the Anthropic Ruby SDK (1.64.0 or later, no beta header). Its first, positional argument is the thing being uploaded. Its `content_type:` keyword is the MIME type: `"application/pdf"` for a PDF, `"text/plain"` for a text file. A file on disk goes in as a `Pathname`, since a plain `String` is taken as the contents.

```ruby
require "pathname"

pdf  = Anthropic::FilePart.new(Pathname("report.pdf"), content_type: "application/pdf")
text = Anthropic::FilePart.new(Pathname("notes.txt"), content_type: "text/plain")
```